An internet provider's support bot walks customers through router problems, often over thirty exchanges of "try this, what do the lights show?" The developer budgeted for approximately 30 percent more tokens on Claude Haiku 5.5 because of its newer tokenizer. Long sessions overshoot that estimate.

The extra comes from thinking blocks, the `thinking` content blocks produced on assistant turns. Claude Haiku 4.5 kept only the latest turn's blocks. Claude Haiku 5.5 keeps the blocks from all earlier assistant turns in context and counts them as input tokens. Multi-turn conversations therefore carry more input than the tokenizer change alone explains.

Thinking block clearing is the feature that removes older blocks. It fits better than rewriting the history by hand, because changing earlier turns invalidates thinking blocks on Claude Haiku 5.5 and conversations that send them back should stay append-only.